**Percent-of-token-quota calculation has no denominator**

*So I wrote a tiny helper that divides tokens left by the token cap, and it worked nicely with OpenAI. Then I aimed my OpenAI SDK client at Claude and the cap lookup finds nothing. Did I break something?*

Your helper is looking under a name that Claude doesn't send. The Claude API's OpenAI SDK compatibility layer leaves out `x-ratelimit-limit-tokens` and puts the token limit in `x-ratelimit-tokens`, without the word "limit" after the prefix. Use that header as the denominator.

The numerator needs no edit, because `x-ratelimit-remaining-tokens` is fully supported. The same goes for `x-ratelimit-reset-tokens` if you display it. These are rate-limit headers, and they follow Anthropic's standard limits for the `/v1/messages` endpoint.